The smart home assistant in this example adjusts heating through a `set_thermostat` tool. Its developer wanted every command to end in an action, so each Claude API request names that tool in `tool_choice`. When a user disputes a strange temperature, the logs hold a tool call and no reasoning before it.

Forcing the call is the cause. With `tool_choice` set to a named tool, or to `any`, the response starts with the tool call, so no `thinking` block comes first.

The developer should set `tool_choice` to `auto` and move the rule into the prompt, for example: "Call `set_thermostat` whenever the user asks for a warmer or cooler room." A block still isn't certain afterward, because with adaptive thinking Claude skips thinking on requests that it can answer directly.